One chart for every 200-300 words is the visual density that Anthropic's initiating-coverage skill targets in a finished equity research initiation report. To reach it, no selection is made from the Task 4 chart set: all 25-35 charts go into the document, including any optional ones beyond the required 25. The embedding happens in Task 5 (Report Assembly) of the skill, which ships in the equity-research plugin of the financial-services GitHub repository.